A developer of a crossword-clue generator knows which content setting he wants for the traces of his Claude calls, but his first attempt in Ruby put it at the top level of the options and wrote the value as a quoted string.

For an Anthropic Ruby SDK client, the OpenTelemetry content mode lives two hashes deep. `Anthropic::Client.new` takes an `open_telemetry:` hash, that hash holds a `traces:` hash, and `content_mode:` is a key inside `traces:`. The value is written as a Ruby symbol, as in `:content`.

```ruby
client = Anthropic::Client.new(
  open_telemetry: {
    tracer_provider: OpenTelemetry.tracer_provider,
    traces: {content_mode: :content}
  }
)
```

Note the difference in depth: `tracer_provider:` sits directly in the `open_telemetry:` hash, beside `traces:`, while `content_mode:` is one level further in. His fix is to move the key and write `traces: {content_mode: :content}`.